A greenhouse monitoring product collects notes from growers all day and forwards them to an agent session each evening in one large request. On busy days the backlog reaches 120 events. Since the server moved from 0.18.0 to 0.20.0, quiet evenings succeed and busy evenings fail with a `400` error.

The cause is a batch limit in self-hosted Claude Managed Agents 0.20.0: a single request can send at most 50 events, and a larger batch is rejected with `400`. The client has to split the backlog, so 120 events become requests of 50, 50 and 20.

This plain Python helper yields batches of a permitted size, each to be sent as its own request:

```python
def batches(events, size=50):
    for start in range(0, len(events), size):
        yield events[start:start + size]
```

Make this client change before the upgrade's maintenance window when possible.